Before a new account is created, the user has to be shown two documents: your own terms, and a privacy policy that you maintain and that covers details like name and email address. Those details, called Sign-In Data, have to be deleted within 30 days after the user's account with your app closes, or at the user's request, except where law requires retention. For apps built on the beta Sign in with Claude service, these duties come from Section 2 of the Linked Identity Terms published by Anthropic.